"Invalid grant" (4733) on a Zoom authorization code exchange has two possible causes in the Zoom plugin's OAuth token lifecycle guide: 5 minutes passed and the code expired, or the code had already been used. The authorization code is the temporary value an app trades for an access token. The guide's solution is to exchange the code immediately in the callback and not to cache it, because codes are one-time use.